The `script` of the quick-setup job in Claude Code for GitLab CI/CD (beta) can first start a GitLab MCP server. That step is optional and applies only if the setup provides one. The script then echoes the trigger variables and invokes `claude` with a prompt, the `acceptEdits` permission mode, a list of allowed tools and `--debug`.

```yaml
  script:
    - /bin/gitlab-mcp-server || true
    - echo "$AI_FLOW_INPUT for $AI_FLOW_CONTEXT on $AI_FLOW_EVENT"
    - >
      claude
      -p "Task: ${AI_FLOW_INPUT:-'Review this MR and implement the requested changes'}"
      --permission-mode acceptEdits
      --allowedTools "Bash Read Edit Write mcp__gitlab"
      --debug
```